The chain check in Anthropic's single-agent-loop-kit skill opens the tasks for every chain of two or more agents and looks at what they grade. One requirement is the end of the chain: the change in the systems, or for a read-only chain the fact the customer needed. The other is each fact that had to survive a handoff, such as an id, date or amount, named from a production trace of that chain. A task that only checks wording, or only the first agent's part, does not cover the chain. Neither does a task that fails today, until what it fails on is written down.